Deciding precisely who in a company may use a given Claude product or connector is a task that falls to admins. They do it by setting up groups, roles, and capabilities, which together determine each person's access. A connector here means a link that gives Claude context from another tool, such as Slack or Google Drive. Anthropic provides this form of governance in Claude Enterprise, alongside single sign-on (SSO) and role-based access control.